**`Your organization may apply global configuration to Claude Code`**

`Your organization may apply global configuration to Claude Code` is a message that Claude Code shows to Team and Enterprise users. It is a notice and nothing more, so a user who sees it can keep working. Those are the plans on which server-managed settings are available, the feature that lets organization Owners configure Claude Code centrally from the claude.ai console.